**Q: When I run `/competitive-brief` from Anthropic's marketing plugin, my own company always shows up in the messaging table next to the competitors, right?**

Not always. The competitive-brief skill, part of the marketing plugin in Anthropic's knowledge-work-plugins GitHub repository, tells Claude to include your company in the Messaging Comparison Matrix only if you provided your positioning context. That context is an optional but recommended input covering what you sell and to whom, your positioning or value proposition, and your key differentiators. The matrix is a table with one column per company and five rows: primary tagline, target buyer, key differentiator, tone/voice and core value proposition. Supply your positioning when you start, and your column sits beside Competitor A and Competitor B.